**Q: What must a draft from Anthropic's clinical-trial-protocol skill say about how participants are assigned to arms?**

For a randomized trial, the skill in the anthropics/healthcare repository tells Claude to specify these points in protocol Section 6.4:

- **Procedure:** a computer-generated randomization schedule, permuted blocks, or stratified randomization.
- **Allocation ratio:** the split between arms, such as 1:1 or 2:1.
- **Stratification factors, if applicable:** examples are age <65 vs ≥65, disease stage and site.
- **Randomization system:** an Interactive Web Response System (IWRS), an Interactive Voice Response System (IVRS), or sealed envelopes, with the method named.

The generated protocol does not substitute for review by a professional biostatistician.